**A session that appears to have cost $500**

Seeing "500" in the cost data of a Claude Managed Agents session can be alarming until the unit is clear. The figure is an integer string in minor units, meaning cents, so it represents $5. It is cumulative for the session and is priced at public list rates. The value is the `amount` half of an `{amount, currency}` pair, and that pair is returned in the session object as `usage.list_cost`.